# Decision Guide: Matching a Visual Task to a Claude Technique

Start from the kind of visual input that you have. The guidance below applies to Claude Opus 4.5 and Claude Opus 4.6, whose vision capabilities are stronger than those of previous Claude models.

**You have images and need data out of them.** Both models outperform earlier Claude models at image processing and data extraction. The gain is most noticeable when multiple images are present in context, as when several photographed price lists must be read together.

**Your input is a screen.** In computer use, the model works from screenshots. The vision improvements carry over here: Claude Opus 4.5 and Claude Opus 4.6 interpret screenshots and UI elements more reliably than their predecessors.

**Your input is a video.** Break it up into frames and have either model analyze the frames.

**The detail that matters occupies one part of the image.** Give Claude a crop tool or an agent skill that lets it "zoom" in on the relevant regions. In testing, this ability produced consistent uplift on image evaluations. Anthropic publishes a recipe for the crop tool at https://platform.claude.com/cookbook/multimodal-crop-tool.

| Input | Approach with Claude Opus 4.5 or Claude Opus 4.6 |
| --- | --- |
| Several related images | Rely on the improved extraction with multiple images in context |
| Screenshots and UI elements | Computer use, which shares the vision gains |
| Video | Split into frames |
| A relevant region within an image | Crop tool or agent skill for zooming |

The rows are not exclusive. Cropping is a further boost on top of the models' improved vision, so a developer who extracts figures from a dense chart can choose Claude Opus 4.6 and also supply the crop tool.